**Only 20 memory stores come back from Bedrock. Can I set the page size to 500?**

No, 100 is the ceiling. On the beta List Memory Stores (Amazon Bedrock) endpoint of the Claude API, the optional `limit` query parameter sets the maximum number of stores returned per page. It defaults to 20, which explains what you're seeing, and its maximum is 100.

```
GET /anthropic/v1/memory_stores?limit=100
```

To collect more than 100 stores, make several requests. Each response includes a `next_page` cursor, which you pass as the `page` query parameter of the following request until `next_page` is `null`.